Each step up in effort bought a higher solve rate at a higher price in one September 19 to 20, 2026 measurement. An attempt cost $0.35 USD at `low` and 74.8% were solved. The default, `medium`, reached 86.6% for $0.84, `high` reached 88.4% for $1.38, and `xhigh` reached 91.1% for $4.11. The two end points rest on one attempt per task, against five for the middle two. The model was Claude Opus 5.5 working alone on Anthropic's internal agentic-coding benchmark of 370 repository tasks.